**Q: My loop over `GET /v1/user_profiles` in the Claude API stops when a page has fewer items than `limit`. That's the standard end-of-list signal, right? I'm filtering with `enforcement_status[]=banned` and the results look incomplete.**

That stopping rule is the likely bug. On the beta List User Profiles endpoint, a request with `enforcement_status[]` set can return a page with fewer than `limit` profiles, or an empty `data` array, and still include a `next_page` cursor. The service examines a bounded number of profiles per request, so a short page does not prove that nothing else matches.

Only a `null` value in `next_page` means the listing is complete. Change the loop so that it ignores page size, passes each non-null `next_page` back as the `page` query parameter, and exits when `next_page` is `null`.